**We turned thinking off for a conversation that hit the preserved-thinking 400. Does the usual `drop_block` recovery still apply?**

No, this case calls for manual removal. On the Claude API, strip by hand where thinking is off, where the setting can't be sent, and after you remove a secret, personal data or injected text. In that last case `"drop_block"` is the wrong tool because it leaves the thinking in your stored history.

Delete the block that the error names along with every later `thinking` and `redacted_thinking` block, and keep them out of future requests. Check the history's shape first: if it holds `role: "system"` messages or two messages of the same role in a row, strip every `thinking` and `redacted_thinking` block instead.